**Timeline: how Pratham's Anytime Testing Machine developed**

The stages below follow the Claude customer case study on Pratham, an education nonprofit founded in India. The Anytime Testing Machine (ATM) is Pratham's system for automated practice assessment and feedback.

**Early reach.** Through Second Chance, Pratham's program for women preparing for the grade 10 exam, the ATM had already reached more than 4,000 learners and auto-graded roughly 8,000 assessments in six Indian states. Scaling was challenging, because grading could be inconsistent and no structured method existed for measuring accuracy against curriculum standards.

**Model selection.** Pratham evaluated multiple models and picked Claude. AI Lead Sravana Chandra credited Claude's consistent performance across the tasks tested, together with Anthropic's focus on safety and responsible AI.

**Calibration, over several months.** Teams from Anthropic and Pratham met one to two times per week to tune each stage of the pipeline. Measured against expert-reviewed benchmarks, grading accuracy began at around 30% and reached roughly 80% through iterative prompt refinement and evaluation design.

**At the time of the case study.** The Claude-powered system had completed more than 1,500 student assessments across 20 schools, with plans to extend it to hundreds of thousands of students across India.

**By the end of 2026 (planned).** Separately, Second Chance, then serving 15,000 women, planned a full migration to the Claude-powered pipeline.

**Longer term (envisioned).** Co-founder Madhav Chavan treats assessment as a starting point. He pictures a system in which students could eventually be tested on any topic, beyond what the curriculum prescribes, and earn a credential for what they actually know.